**Missing scopes, wrong app type and the error they produce**

Two mistakes account for almost every case of one common Zoom Team Chat API failure: scopes that are missing, and an app of the wrong type. The API's calls need a user token with the right scopes. The Zoom plugin's team-chat skill, in Anthropic's knowledge-work-plugins repository, says these mistakes are almost always what lies behind the error "invalid access token".